Displaying what a speaker said and tracking the state of captioning are served by separate events in the Zoom Video SDK for Web. For the transcribed text, the speaker and the done flag (true for final, false for interim), the Zoom plugin's live transcription guide in Anthropic's knowledge-work-plugins repository points to `caption-message`, raised as text comes in. For the language and enabled state, delivered whenever status changes, it points to `caption-status`.

```javascript
client.on('caption-status', (payload) => {
  const {
    autoCaption, // Auto-captioning enabled
    language,    // Caption language name
    lang,        // Language code
  } = payload;
});
```